**Can I still read `filename` from older Compliance API activities?**

*I know new Activity Feed records drop file names. Surely an activity from August 2026 still carries one?*

It doesn't. The September 24, 2026 change to the Compliance API Activity Feed was retroactive: the `filename` and `title` fields on file, project document, and artifact activities became always empty or omitted, including on activities recorded before the change. Re-querying an old date range therefore brings back no file names, project document names, or artifact titles. The activity still carries an ID, and that is the route to the name. Look the item up by that ID with a Compliance Access Key that has the `read:compliance_user_data` scope. Write your parser to accept both an empty field and a missing one.